**How to present a URL mode elicitation in an MCP client**

URL mode elicitation in the Model Context Protocol (MCP), version 2026-07-28, lets a server ask the client to take the user to an external page for an interaction that must not pass through the client. A client that supports it declares the mode on each request:

```json
{
  "_meta": {
    "io.modelcontextprotocol/clientCapabilities": {
      "elicitation": {
        "form": {},
        "url": {}
      }
    }
  }
}
```

When a URL mode request arrives, handle it in this order.

1. **Leave the URL untouched.** A client MUST NOT automatically pre-fetch the address or any of its metadata.
2. **Name the requester.** The interface MUST indicate clearly which server wants the information, and it SHOULD make plain what is being requested and why.
3. **Show the whole address.** The full URL MUST be visible for examination before the user consents. Highlighting the domain is recommended (SHOULD) as a defense against subdomain spoofing.
4. **Flag odd addresses.** Clients SHOULD warn about ambiguous or suspicious URIs, such as ones that contain Punycode.
5. **Wait for a decision.** The URL MUST NOT be opened until the user gives explicit consent. Clients SHOULD implement approval controls and SHOULD let the user decline at any time.
6. **Open it where you cannot look.** The method of opening MUST keep both the client and the language model from inspecting the page content or what the user types. On iOS, SFSafariViewController is a good choice and WkWebView is not.